About to write an integration from scratch, a game developer pauses. His tabletop-campaign assistant on the Claude API needs outside tools, and he concluded that nothing suitable existed after scanning the servers shown in Anthropic's documentation.

That list contains examples only. It shows remote MCP servers, which provide remote access to services and tools through the MCP protocol and which developers connect to with the Anthropic MCP connector API. Hundreds more MCP servers can be found on GitHub at https://github.com/modelcontextprotocol/servers, so he has a much larger set to search first.

If he finds a remote MCP server that fits, he should connect only if he trusts it, after reviewing its security practices and terms. He then reads that server's documentation, makes sure he has the necessary authentication credentials, and follows the connection instructions its provider gives.